**Q: A colleague said to use `AnthropicGoogleCloud`, but I'm in Go and can't find a type by that name. What am I looking for? This is for Claude Models on Google Cloud (Anthropic managed).**

In Go, call `googlecloud.NewClient()`. `AnthropicGoogleCloud` is the name of the beta SDK client for Claude Models on Google Cloud (Anthropic managed), but six languages name it differently:

| Language | Name |
| --- | --- |
| Go | `googlecloud.NewClient()` |
| C# | `AnthropicGoogleCloudClient` |
| Java | `GoogleCloudBackend` |
| PHP | `Anthropic\GoogleCloud\Client` |
| Ruby | `Anthropic::GoogleCloudClient` |
| Rust | `google_cloud::Client` |

Under any of these names, the client resolves your Google credentials and constructs the base URL from your project, location, and workspace ID. The Go package installs with `go get github.com/anthropics/anthropic-sdk-go/v2/googlecloud`.